**Pull request review: a teardown checklist for an agent test environment**

*Context:* the test environment runs Claude Managed Agents through Claude Models on Google Cloud (Anthropic managed), which is the Claude API run by Anthropic and reached through a Google Cloud project. The submitted checklist reads:

```text
1. Revoke the test service account's Google Cloud access (this stops all its agent work).
2. For any leftover session: send user.interrupt, then user.message "please wrap up".
3. Delete the session right away.
4. Handle the scheduled deployment like a session.
5. Next sprint: switch from cloud sandboxes to self-hosted sandboxes.
```

**Line 1.** The parenthetical is wrong. Access is checked at the moment a session or deployment is created and not while it runs. The account's running sessions will carry on, and its scheduled deployment won't re-check its creator's access on later runs. Please add a step that reviews every session and deployment this identity created.

**Line 2.** Keep the `user.interrupt` event and remove the follow-up. When you are stopping a session, no `user.message` event should come after the interrupt.

**Line 3.** A wait is missing. The session's status has to be `idle` first. After that, archive or delete the session if nobody needs it.

**Line 4.** The two have separate stop mechanisms. `user.interrupt` is how you stop a running session. For a scheduled deployment (a beta feature), the choices are to pause it, update it or archive it.

**Line 5.** Both sandbox types are offered here, and both are in beta. Before committing to the switch, read the entries on memory stores and workers in the offering's "Features not supported" list, since they concern self-hosted sandboxes.